The `workspace` field in a log line decides whether an operator may follow the standard setup for workload authorization grants (beta, per-agent OAuth tokens) on self-hosted Claude Managed Agents. Before allowing hosts, list agents through the API and find that call's `/v1/agents` `request` line in a server's `info`-level log. Status `200` without `workspace` means proceed. A `workspace` field means stop, as the steps can open other hosts; turn to the `config.mcp.allowed_hostnames` rules in the documentation in your release's archive. When the line is absent or shows a different status, correct the call or the log level and repeat.